**What is the Growthbook plugin in the Claude marketplace, and who's behind it?**

The Growthbook plugin is an MCP server, a program that gives an AI assistant a set of tools for working with an outside service. Here the service is GrowthBook, an open source feature flagging and experimentation platform. Ryan Feigenbaum made the plugin. Its Claude marketplace listing puts it in the Verified developer tier, and Verified plugins come from developers whose identity Anthropic has verified. The listing's own one-line description reads: "MCP Server for interacting with GrowthBook - an open source feature flagging and experimentation platform."